**Q: Before I pitch it to my manager: what kind of work is Claude Opus 5 meant for, and would moving off Claude Opus 4.8 mean rewriting everything?**

Claude Opus 5 is built for complex agentic coding and enterprise work. "Agentic" means that the model carries a task through many steps and tool calls, and long-horizon tasks of that kind are a particular strength.

A full rewrite isn't the starting point. Prompts written for Claude Opus 4.8 perform well on Claude Opus 5 out of the box, so you can run your current prompts first and see what comes back. Some behaviors often do need tuning afterward. For example, Claude Opus 5 writes longer user-facing responses by default than prior Opus models, and it narrates readily during agentic work.